"Treat the first output as a draft" is lesson 15 of the Claude Academy course AI Fluency for Scientists (beta) and takes 5 minutes. It presents iteration as a key AI fluency skill. The learner is told to assume that the first output from an AI such as Claude is a draft, and to make it better by giving feedback, as one would with a colleague.